An organization may want to ask about access to Claude Mythos 5.1, a model restricted to approved partners under limited access programs. It may also have questions about grants or about Anthropic's security and privacy controls. Under the policies for Covered Models, the Claude models designated for additional safeguards, all of these inquiries go to the same place: the organization's Anthropic account team.